`mcp_toolset` entries, which represent MCP tools, sit in the `tools` array of a Claude Managed Agents agent next to two other kinds: the pre-built Claude Agent tools (`agent_toolset_20260401`) and custom client-side tools. The connections to MCP servers are declared elsewhere. They belong in `mcp_servers`, a separate array of `agents.create()` that links the agent to standardized third-party capabilities such as GitHub or Asana.